**Matching fallback configuration to your session's model in Claude Code**

What a Claude Code session on Microsoft Foundry, Amazon Bedrock, or Google Cloud's Agent Platform needs for safety-classifier fallback depends on its model, beyond the Opus ID that all sessions place in `ANTHROPIC_DEFAULT_OPUS_MODEL`. A session on Sonnet 5.5 or later launches with its full model ID and needs a different Sonnet to re-run flagged requests on, named in `ANTHROPIC_DEFAULT_SONNET_MODEL`. Opus 5 or later also launches by full model ID, with the Opus variable pointing at a different Opus model. A Fable session identifies its own Fable model through `ANTHROPIC_DEFAULT_FABLE_MODEL`.